**What `DELETE /slack_channels/{id}` deletes in Claude Tag**

`DELETE /slack_channels/{id}` removes a Slack channel from Claude Tag, and the removal can't be undone. It deletes the channel's settings, bundle attachments, sessions, transcripts, memory, routines, and artifacts in Claude Tag. The channel in Slack is not changed. This request belongs to the Claude Tag API, which your own systems use to manage Slack channels for Claude; the API is in beta and available to organizations on a Claude Enterprise plan.